While writing onboarding notes, a cloud engineer at a furniture manufacturer tries to reconstruct exactly which identity-provider tokens are allowed to authenticate for the Claude API. He hopes the organization's activity history holds the full matching logic.

What grants that access is an OIDC federation rule. A rule allows tokens from a federation issuer (a registered external identity provider) to authenticate as a service account, a user or an OAuth app. The Claude Compliance API activity feed records a rule's creation as `platform_federation_rule_created`:

```http
GET /v1/compliance/activities?activity_types[]=platform_federation_rule_created
```

The event won't give him everything. Rules may additionally match on token claims or on a condition expression, and neither is included in `platform_federation_rule_created`, so those details cannot be rebuilt from that event.